A Claude artifact, meaning a deck, document, dashboard or other item that Claude makes for a user, is visible only to its creator until they share it. The reach of a shared link depends on the plan. On Team and Enterprise plans, links stay inside the organization unless an Owner or Primary Owner turns on External sharing in Organization settings > Artifacts. On Free, Pro and Max plans, users can share with anyone who has the link.